A shop's product tagger asks Claude for a few category labels per item, and the developer sees no reason to pay for much reasoning. The Go service tries to switch it off on Claude Opus 5.6 and gets a 400. Trying a small fixed token allowance produces the same status.

Thinking, Claude's internal reasoning, cannot be disabled on Claude Opus 5.6, Claude Sonnet 5.6 or Claude Opus 5.5. In the Anthropic Go SDK, both of these `Thinking` values are rejected with a 400 on those models, whichever effort level accompanies them:

```go
anthropic.ThinkingConfigParamUnion{OfDisabled: &anthropic.ThinkingConfigDisabledParam{}}
anthropic.ThinkingConfigParamOfEnabled(1024)
```

The working approach is to leave `Thinking` unset in `anthropic.MessageNewParams` and control depth with `Effort` under `OutputConfig`. Effort is the cost-quality control, and lowering it takes the place of disabling. It defaults to `medium` on these three models, so the tagger would choose a lower level.